**Q: Where do files go in a Claude project, which formats work, and what's worth uploading?**

Files go in the project's knowledge base, which sits on the right side of the project's main page under "Context" or "Files." Click "Add" or "+" there. Supported types include PDF, DOCX, CSV, TXT and HTML, among others.

Four kinds of material are worth uploading:

- Reference documents, such as brand guidelines, style guides and templates
- Background materials, such as research reports, meeting notes and requirements docs
- Examples of work you want Claude to emulate
- Technical documentation or specifications

Claude references these documents across all chats in the project, so each one needs uploading only once.